The Valuecase App on the Claude marketplace gives Claude tools for creating, archiving and staffing spaces, which are the digital sales rooms and onboarding spaces in a Valuecase workspace. Three of them create things: `create_space`, `create_page` and `create_block`. The tool `archive_space` handles archiving, and `add_space_stakeholder` is the one for adding a stakeholder to a space.